A patent-search tool has run on Claude Opus 5.5 for months. Its developer changes only the model ID to `claude-fable-5-2` to try deeper research runs, and every request now comes back with a 400 error.

One cause to check is data retention. Claude Opus 5.6 and Claude Fable 5.2 require 30-day data retention. Claude Sonnet 5.6, Claude Haiku 5.5, Claude Opus 5.5, Claude Sonnet 5.5 and Claude Haiku 4.5 don't have that requirement, so a configuration that works with them may not work with the other two. The Claude API returns a 400 error when the configuration doesn't meet a model's retention requirements.

There is an exception: some organizations qualify to use Claude Opus 5.6 and Claude Fable 5.2 with zero data retention (ZDR) instead. Anyone with a ZDR arrangement, or using a cloud platform, should check the model-specific data retention requirements before switching.